An organization's IT team sets the boundary within which highly sensitive personal data may be handled, and that approval has to be explicit. A person deciding whether to hand Claude a task involving such data should check whether it falls inside the approved boundary. If the data sits outside it, Claude Cowork is not the right tool for that task.